**Does having an MCP name in my extension identifier let me use the brand?**

*Our extension's identifier includes an MCP trademark, so I figured we can market it as endorsed by the Model Context Protocol. Right?*

That's mistaken. Under the trademark policy in SEP-2133 (the MCP extensions proposal, created 2025-01-21), using MCP trademarks in an extension identifier, the `{vendor-prefix}/{extension-name}` string that names an extension, grants no trademark rights. Third parties may not use "MCP", "Model Context Protocol" or confusingly similar marks in ways that imply endorsement or affiliation. The policy also stays out of questions about other names: MCP makes no judgment on the trademark validity of terms used in extensions. These terms reflect the Final SEP as accepted, without later changes.